**Two services, one conversation: do both need the beta?**

*Our intake service starts Claude API conversations with server-side fallback enabled. A second worker continues them later and sends no betas. It works most days. Safe to leave?*

It will break on any conversation where the history holds a `fallback` block. Server-side fallback retries a refused request on another model, and the response can carry `fallback` blocks that then become part of the history. The API accepts those blocks only when the request has the `server-side-fallback` beta. Without it, your worker gets a 400 `invalid_request_error` saying that the input tag `'fallback'` doesn't match any expected tag.

Have both services send the beta, for example `server-side-fallback-2026-07-01`, on every request of the conversation, including turns long after the first.